**`Failed to resume session` on Windows before Claude Code v2.1.282**

`Failed to resume session <session-id>` was where `claude --resume <session-id>` ended, before Claude Code v2.1.282, when Windows failed to read a session's transcript with the system error EBADF. No explanation followed. A `-p` run on those versions printed only the system error text, for example:

```text
Failed to resume session: EBADF: bad file descriptor, read
```

Starting with v2.1.282, Claude Code adds a message that names likely causes, such as software intercepting file reads, and what to try.